Anthropic's changelog entry for Claude Opus 5 included a chart of reasoning pass rate that compared three models: Claude Opus 5, Claude Fable 5 and Claude Opus 4.8. The comparison was made at the same cost per task. Under that condition, the chart placed the pass rate of Opus 5 above the pass rates of both Fable 5 and Opus 4.8.